A graduate student in epidemiology wants her own write-ups to read like an edited trial forecast, so she looks up the sentence rules behind one. They sit in the copy-editing prompt of Anthropic's Clinical Trial Forecast skill, which directs Claude when it rewrites one part of a report. The style is one idea per sentence, 12–22 words, active voice, no filler adverbs, and abbreviations defined once in place.

The prompt also says when to use bullets. Wherever the content is a list of facts, groundings or options, it goes into bullets, with one full sentence per bullet. Prose is reserved for places where an argument needs it. If her draft lists four modelling options inside a paragraph, the same rules would turn them into four bullets, each a complete sentence.